**Q: How long does a TRES Finance report take to generate?**

It depends on the size. According to the tres-report-create skill in the TRES Finance plugin for Claude Code, small reports finish in seconds. Large ones, meaning reports with many assets, wide date ranges or large organizations behind them, can take anywhere from minutes to hours. Because of that spread, the skill tells Claude to set the user's expectations early. While the report runs, Claude polls its `status`, and once the status is `DONE` it shares the report's `link`, the presigned download URL, with the user.